# Lab exercise: enable context editing and inspect the response in Python

**Goal.** Send one Claude API request with a beta feature switched on, look for response fields that the Anthropic Python SDK doesn't document, and release the connection afterward.

**Preparation.** Run `pip install anthropic` on Python 3.10 or later and set `ANTHROPIC_API_KEY`.

**Step 1: choose the namespace.** Beta features are new functionality that developers can try and comment on early. The SDK places most of them under the client's `beta` property, so this lab calls `client.beta.messages.create()`.

**Step 2: name the feature.** Each beta feature has a beta header, a string that switches it on when listed in `betas`. Context editing uses `context-management-2025-06-27`.

**Step 3: run the program.**

```python
from anthropic import Anthropic

with Anthropic() as client:
    response = client.beta.messages.create(
        model="claude-opus-5-6",
        max_tokens=1024,
        messages=[{"role": "user", "content": "Name three prime numbers."}],
        betas=["context-management-2025-06-27"],
    )
    print(response.model_extra)
```

**Step 4: read the output.** The response is a Pydantic model, and `model_extra` holds its extra fields, meaning the undocumented ones, as a dict. For a field whose name you already know, attribute access works too, in the style of `response.unknown_prop`.

**Step 5: note the cleanup.** Leaving the `with` block closes the HTTP client without further code.

**Variations to try.**

1. Replace the `with` statement by `client = Anthropic()` and finish with `client.close()`, the manual way to shut the client.
2. Remove the `close()` call as well. The SDK then falls back on its default, which closes the underlying connections when the client object is garbage collected.